**Choosing a standing job for Claude with the Fullstory connector**

Fullstory's listing on the Claude marketplace suggests that Claude can be given a standing job in the form of a scheduled task. Its reasoning is that every answer Claude gives through the connector links to the proof. It proposes three jobs, and each suits a different need.

*If the worry is breakage that no log reports,* the match is the silent-failure watch. Claude looks over key flows hourly for signs of frustration that came without a logged error. Anything new gets flagged.

*If the need is to understand incoming tickets,* the match is bug scoping. For a new ticket, Claude opens the session behind it, diffs the screen at the moment things broke, and counts who else ran into the same bug.

*If the question is what to fix first,* the match is the opportunity engine. Every Monday, Claude compares converters with drop-offs and ranks fixes by users recovered.

The three also differ in rhythm and result:

| Job | Timing or starting point | What Claude produces |
|---|---|---|
| Silent-failure watch | Hourly | A flag on anything new |
| Bug scoping | A new ticket | A screen diff and a count of others affected |
| Opportunity engine | Every Monday | Fixes ranked by users recovered |